**Which updates refresh the version an agent delegates to?**

Only an update that includes the list itself sets the referenced version again. In the Claude Managed Agents beta, changing a delegating agent's `description` or `system` without sending the list leaves its references where they were. The version is first fixed when the delegating agent is created. A reference written without `version` captures whichever version is newest at the time and then stays there, however many versions follow. The list in question is `predefined_agents`, found in `subagents` and `workflows`.